Which level should a Claude Opus 5 request use? Your evals decide, and settings copied from an older model should be re-tested in a new sweep across levels. From the `high` default, go down freely to `medium` or `low` where quality survives, because that is the main way to save tokens and time. Go up to `xhigh` for demanding agentic or coding jobs, and to `max` only if unconstrained spending is justified by the task. These five values belong to the Messages API's `output_config.effort`.